**Runbook review: Helm cleanup for a corrected Claude Enterprise MCP tunnel**

A team runs a Claude Enterprise MCP tunnel with Helm and Argo CD under the install name `mcp-tunnel`. They fixed a wrong `tunnel.id` and stored a new connect token in a new Secret. Their draft cleanup notes read:

```text
1. Turn Argo CD automated sync back on.
2. Delete every Secret in the mcp-tunnel namespace except the new one.
3. Leave setup tokens alone; setup already passed.
```

**Comment on line 1.** Move this to the end. The cleanup order is: revoke setup tokens for the correct tunnel, compare certificate authority (CA) fingerprints, revoke credentials on the wrong tunnel, delete the replaced connect token Secret, and only then restore Argo CD. The line also forgets `setup.skip`. It was set to `false` when the fix started and automated sync was switched off, so return it to the value recorded then.

**Comment on line 2.** This deletes too much. The Secret named `mcp-tunnel` must stay. Two deletions are called for: the old connect token Secret, whose name was recorded from `tunnel.connectTokenSecret` before the switch, and any `tunnel-setup` Secret, which goes when the setup tokens are revoked.

**Comment on line 3.** Revoking setup tokens is the step that is always done, so it belongs first. An Owner or Primary Owner opens the correct tunnel from **Organization settings > Tunnels** in claude.ai and revokes, under **Setup tokens**, every token the team obtained for it, apart from those already revoked.

**Missing steps.** The install used another tunnel's ID, so the notes need the fingerprint comparison and the revocation on that tunnel.

If this is a research preview tunnel, confirm release 3.0.0 or later before following any of these steps.